**A group cleanup removed someone's reporting rights**

At a media agency on Claude Enterprise, an administrator pruned group memberships. Afterward Grace, the Primary Owner, checks on an account director who had been running Claude usage reports for his team and finds a badge beside his name.

On the smart reports **Manage access** screen, his row shows **Needs the permission**. The badge means that the person has no role granting permission to run smart reports. One cause is removal from the **Smart Reports delegates** group, which smart reports creates automatically along with a custom role of the same name.

Grace clicks **Add to the Smart Reports delegates role** on his row to add him back. There is one exception: if the automatic role itself lost the **Smart Reports delegated admin** permission, she must first restore it in **Organization settings > Roles**.